A candle maker sells through an online store and has a question about her business data. She can phrase it easily in ordinary words, but she has never written a database-style query.

Shopify's Sidekick addresses this gap. According to Anthropic's article on AI in retail, Shopify deployed Claude to power Sidekick, an AI assistant that translates complex merchant requests into actionable insights. A merchant asks a question in natural language, and Claude converts it into ShopifyQL queries. Such queries previously required technical expertise.

For the candle maker, this means typing the question as she would say it aloud and leaving the conversion into ShopifyQL to Claude. Anthropic presents Shopify as one of the organizations pulling ahead, each of which started with a specific operational problem, proved value within weeks, and expanded from there.